**Two defaults that apply when a model update says nothing**

Standard speed and a default effort level are what an agent in Claude Managed Agents (beta) ends up with after moving to a new model through an update that names neither. The effort default applies only to models that accept an effort level, and it isn't guaranteed to equal the one the same model uses on the Messages API. Start from the new model's recommended level and set `effort` explicitly. To stay in fast mode, with its premium prices, on a model that supports it, set `speed` to `"fast"`; left out, `speed` is `"standard"`.